**Where on disk does the product-legal plugin put the files for each client matter, and what's in them?**

Anthropic's claude-for-legal product-legal plugin stores all matter data under `~/.claude/plugins/config/claude-for-legal/product-legal/matters/`. Every matter gets a folder named after its slug, the matter's short identifier:

```
matters/
└── <slug>/
    ├── matter.md
    ├── history.md
    ├── notes.md
    └── outputs/
```

The client, counterparty, matter type, key facts and overrides are recorded in `matter.md`. A dated log of events, decisions, drafts and reviews goes in `history.md`, and `notes.md` is for free-form working notes. The `outputs/` subfolder is optional and holds skill outputs for that matter.